A developer on a home-renovation estimator is about to write a daily job that lists every object in the bucket holding Claude's safety data. Daily listings for the main prefixes are already part of the setup.

The setup file for customer-owned storage, a feature of Enterprise Frontier Safeguards (EFS, in beta) on Claude Platform, configures S3 Inventory on the bucket. Daily reports cover `slab/` and `media/`, and Amazon S3 delivers them under `inventory/` in the same bucket. Two more reports cover those same prefixes under `safeguards-data/`, and they arrive under `safeguards-data/inventory/`.

The bucket policy lets Amazon S3 deliver these reports, and a lifecycle rule expires inventory reports after 14 days, so he shouldn't expect older ones to be there. Anyone who builds the bucket without the setup file needs matching inventory reports.